Ravi gave his TypeScript warehouse agent a custom tool that reorders stock, with its `permission_policy` set to `always_ask`. During a busy week he added the tool to `allowedTools` to stop the confirmations, and they kept coming.

In the Claude Agent SDK, no allow rule approves calls to a custom tool that the application marks `always_ask`, not even an `allowedTools` entry. Ravi has two routes. He can decide each call in the `canUseTool` callback, the function that handles calls needing approval. Or he can change the tool's policy mid-session so the calls stop arriving there.

The permission mode matters as well. In `auto`, `plan`, and `bypassPermissions` mode, such a call can in some cases be approved before the callback runs, so `always_ask` doesn't guarantee that his callback sees it. In `dontAsk` mode, Claude Code denies these calls.